Storing a prompt in the cache on Claude Opus 5 is more expensive than sending it as ordinary input. For a 200,000-token prompt, plain input at $5 per million tokens costs $1.00. Writing those tokens to the cache costs $1.25 at the rate of $6.25 per million, or $2.00 at the rate of $10 per million. The lower of those two rates is the 5-minute cache write of prompt caching, and the higher one is the 1-hour cache write.